Strangers send pull requests to a birdwatching log's repositories every week, and the maintainers welcome them. One maintainer wants all of the group's GitHub Actions jobs to reach the Claude API, so she drafts a single entry that trusts anything under the organization's name.

She is configuring Workload Identity Federation (WIF), in which a workflow trades its GitHub identity token for a short-lived Anthropic access token, and a federation rule's `match` block decides which runs qualify. Her draft is unsafe:

```json
"match": { "subject_prefix": "repo:your-org/*" }
```

On its own, that prefix covers each repository the organization owns. Because nothing constrains `ref`, `pull_request` runs triggered from forks match as well, so whoever can open a pull request against a matching repository could get a federated Anthropic token. She should name one repository, as in `repo:your-org/your-repo:*`, and add `"ref": "refs/heads/main"` under `claims`.